`v6.7.5.37500` is the Zoom Meeting SDK for Android package version that was observed locally, paired with a docs baseline consisting of the Meeting SDK Android documentation tree as it stood at crawl time. Both are listed under "Observed Versions" in `versioning-and-compatibility.md`, a file in the Meeting SDK skill of the Zoom plugin for Claude, found at `partner-built/zoom-plugin` in anthropics/knowledge-work-plugins.